**A missing or broken plugin folder still joins the session**

In the TypeScript Agent SDK, adding a plugin folder that doesn't exist, or whose plugin fails to load, can leave `reloadPlugins()` resolving without `held: true` while the folder is missing from `result.plugins`. Claude Code keeps the folder in the session even so, which means the fix is to repair it and reload without listing it in `addPlugins` (Agent SDK v0.3.301 and Claude Code v2.1.301 onward) again. The field that points to this cause is `result.error_count`, which is at least `1`.